On the kiosk of a bike-share repair depot, the final line on screen stays up as the job summary. One morning that line, from Claude Opus 5.5, says the response was cut off, and mechanics are unsure whether the parts check finished.

The kiosk displays progress updates, the notes that Claude writes between tool calls. They come back as thinking blocks with text on the Messages API when `thinking.display` is `"updates"` and the beta `thinking-display-updates-2026-08-18` is sent. A response that is interrupted before it finishes can end with a progress update that says so. An app that shows every update may therefore display such a note as its last one.

The parts check should be treated as unfinished. The developer stops using the last status line as a summary, marks the job incomplete in that case, and adds a path to continue it.